Third-party platform deployments of Claude for M365, Anthropic's Office add-in, offer no add-in setting that stops usage events or error reports. This includes deployments managed from the Enterprise Admin Console. An administrator does have one network-level option: blocking the Sentry host that appears in the add-in's network allowlist. The block has a limit, because crash reports sent to Anthropic continue even when the Sentry host is unreachable.